Safety evaluation results are not part of the specification tables for Claude Haiku 4.5, which cover items such as its 200K-token context window and 64K-token maximum output. Someone asking how the model was assessed for safety, and what Anthropic decided about its deployment, needs a separate document hosted on anthropic.com. That document is the Claude Haiku 4.5 system card, available at https://www.anthropic.com/claude-haiku-4-5-system-card.